**`Anthropic.CheckAssemblyVersionCompatibility` in the Anthropic C# SDK**

`Anthropic.CheckAssemblyVersionCompatibility` is the `AppContext` switch that controls a check added in version 13.11.0 (2026-11-19) of the Anthropic C# SDK. That check throws `AnthropicException` during client construction when the app has a library compiled against a different major version of `Anthropic`. Setting the switch to `false` turns the check off, and the call has to run before a client is built:

```csharp
AppContext.SetSwitch("Anthropic.CheckAssemblyVersionCompatibility", false);
```

The underlying risk remains: the mismatched library can misbehave without an error.